# Worked example: five minutes in the life of a cached MCP tool list

This timeline follows the caching rules of Model Context Protocol (MCP) proposal SEP-2549, created 2026-04-09 and now Final (a record of the accepted design; the current specification is authoritative). The server returns `ttlMs`, a time-to-live in milliseconds, and also advertises `listChanged: true`, meaning it pushes change notifications.

**Minute 0.** The client calls `tools/list` and receives:

```
{ tools: [...], ttlMs: 300000 }
```

It notes the local time of receipt, `t_received`. The response counts as fresh while `now < t_received + ttlMs`. Since 300000 milliseconds is 5 minutes, the window closes at minute 5.

**Minute 2.** The client needs the tool list. The inequality still holds, so it uses the cached copy and sends nothing.

**Minute 5 or later.** The list is needed again, but the TTL has expired and the copy is stale. A client SHOULD re-fetch a stale response on next access, so it calls `tools/list` and starts a new 5-minute window from the new receipt time.

**Partway through the new window.** The server's tools change, and it sends `notifications/tools/list_changed`. A relevant notification invalidates the cached response even while the TTL is active. The client SHOULD re-fetch no matter how much time remains, and here it calls `tools/list` once more.

The two mechanisms divided the work: the TTL spared the request at minute 2, and the notification acted as an immediate invalidation signal. A server MAY also provide `ttlMs` without advertising `listChanged: true`. In that setup the final step does not occur, and the client relies entirely on the TTL.